Retention in Claude Managed Agents (beta) is set per resource:

- Session history stays until you delete the session, and archiving the session keeps it.
- Sandbox state lasts 30 days, counted from the sandbox's creation.
- Files that a session produces are deleted along with the session.
- Files you uploaded, memory stores, and vaults are not deleted with the session and need their own deletion.